A newsroom developer needs a small Python script that asks an agent to list the claims in a draft article, prints the reply for the editor, and exits when the agent stops or something fails. A session already exists.

The session event stream in Claude Managed Agents (beta) handles this in one block: open the stream, send a `user.message` inside it, then loop over the events.

```python
with client.beta.sessions.events.stream(session.id) as stream:
    client.beta.sessions.events.send(
        session.id,
        events=[{
            "type": "user.message",
            "content": [{"type": "text", "text": "List the claims in draft.md"}],
        }],
    )
    for event in stream:
        match event.type:
            case "agent.message":
                for block in event.content:
                    if block.type == "text":
                        print(block.text, end="")
            case "session.status_idle" | "session.error":
                break
```

Opening comes before sending because a stream delivers only events emitted after it opens. Each `agent.message` holds content blocks, and the script prints those of type `text`. Either `session.status_idle` or `session.error` ends the loop.